Mock interviews in a job-seeker coaching app run long, and its Python backend resends the whole exchange on each turn. The developer wants earlier turns reused without tracking positions by hand.

Automatic caching, a form of prompt caching in the Messages API, does this. With the Anthropic Python SDK, `cache_control` is a top-level argument beside `model`, `max_tokens`, `system` and `messages`:

```python
client = anthropic.Anthropic()

response = client.messages.create(
    model="claude-opus-5-6",
    max_tokens=1024,
    cache_control={"type": "ephemeral"},
    system="You are an interviewer hiring for a product manager role.",
    messages=[
        {"role": "user", "content": "I'm ready for the first question."},
    ],
)
print(response.usage.model_dump_json())
```

The cache breakpoint, which marks where the cached prefix ends, lands on the last cacheable block and advances as the interview grows. Everything up to and including that block is cached. Later requests that share the same prefix reuse it automatically.